An administrator reviewing her team's Claude API usage finds steps where an agent reads an enormous amount and writes only a few lines. The step after each one is just as heavy, and she asks the developers why.

A comparable pattern appears in the Claude Cookbook tutorial on Programmatic Tool Calling (PTC), published November 24, 2025. In its regular tool calling run with claude-sonnet-4-6, after the expense records for eight engineers came back, the budget-check response used 51,744 input tokens to produce 290 output tokens, 52,034 in total. The following response again used 52,533 input tokens, with 992 output tokens.

PTC is what she can suggest to the team. It lets Claude write code in the Code Execution environment that calls the tools and strips irrelevant content before it reaches the model's context window, which can dramatically reduce token consumption when tools return large results.